Priya, a freelance translator, routes all her calls through Google Voice and keeps an old landline in her home office. She plans to use one of them to sign up for Claude, and she has also considered generating a number with an app.

None of those three options will work for Claude's phone verification, the step in which a code is texted to a new user. Claude does not accept VoIP (internet-based calling) numbers, Google Voice, phone numbers created using apps, landlines, or other numbers that can't receive texts. The number must also come from one of Claude's supported locations. To create her account, Priya needs to enter a number from a supported location that can receive text messages and falls outside those excluded types.